Whether a live Excel session exists decides how a Discounted Cash Flow workbook gets written. Without one, Claude is to generate a standalone .xlsx file using Python/openpyxl and run `recalc.py` before delivering it. With one, in an Office Add-in, Python/openpyxl is ruled out in favor of Office JS, and the recalculation step drops away since Excel computes natively. Office JS formulas take this form:

```js
range.formulas = [["=D19*(1+$B$8)"]]
```

Derived cells use `.formulas` rather than `.values`, and `range.format.*` handles styling. This split comes from the dcf-model skill in Anthropic's financial-services repository.